Apps that list credential files in the `sandbox` option of the Claude Agent SDK for TypeScript, through `credentials.files`, should check where they set `filesystem.disabled`. Release 0.3.346 stopped honoring `filesystem.disabled: true` from inline `settings` whenever the option names even one such file. The fix is to move `filesystem.disabled: true` out of inline `settings` and into the `sandbox` option.